# The Blender Connector for Claude: An Overview

The Blender connector links Claude to Blender. It reaches whatever scene the user has open through Blender's Python API, which lets Claude read that scene and work with it directly. The Blender developers built the connector, and it was released as part of Claude for Creative Work.

Once the connector is running, four kinds of request are typical. Claude can read a complex node or modifier setup and explain how it works. It can apply the same change across many objects as a batch. It can clear unused data out of the file. It can also write Python that adds new tools to Blender's own interface.

Although Python is the channel Claude uses, the person at the keyboard does not have to know the language. An artist describes the result they want in ordinary words, and Claude writes the Python and runs it. Anyone who wants to check the work beforehand, or pick up some Blender scripting along the way, can ask Claude to show the code first.

The connector is built on the Model Context Protocol (MCP), an open standard. Claude Desktop is where it appears in the connectors directory, but it is not limited to that app: other MCP clients can use it as well, and Claude Code is one of them. Blender's MCP server documentation and the Claude Code MCP guide cover setup outside Claude Desktop.